**Our plugin bundles a skill that clashes with one our organization already has. Must the plugin give way, or can the existing skill go?**

Either can. The Claude Enterprise Plugins API returns 409 `skill_name_taken` when a plugin in the library marketplace contains a skill with the same name as an organization skill, and `details.skill_name` tells you which name collides.

To keep the organization skill, fix the plugin side: retry with an upload, or a version, that has no skill of that name. To keep the plugin's skill as it is, remove the organization skill, which you do in claude.ai. Resending the same files with both skills still in place leaves the conflict unresolved.